A small team runs a recipe-planning app on an earlier Claude model. One afternoon they change the model string to `claude-sonnet-5-6`, and requests that used to work come back with a 400 error. Their first instinct is to wrap the call in a retry loop.

The request settings are the place to look first. On Claude Sonnet 5.6, some settings can return a 400 error, and three named examples are forced tool use, prefill, and sampling parameters. The migration guide for Claude Sonnet 5.6 covers them under "Request requirements", at https://platform.claude.com/docs/en/models/sonnet-5-6/migration-guide#request-requirements.

The team can compare their request-building code against that list, checking whether it forces a tool, prefills the reply, or sets sampling values. Claude can also survey the project without changing any files, using this prompt:

```text
/claude-api list what breaks moving to claude-sonnet-5-6. Don’t edit code.
```